About 90 seconds is the time a member spends responding when their organization's admins ask in-product questions about Claude. The questions come one by one, and a given set is presented to each person a single time. Anyone who dismisses the card has declined. These are the user-facing behaviors of Claude surveys, a feature offered in beta on Enterprise plans that appears in Cowork, chat, or both.